A Python developer has two days to demo an agent that builds seating charts in a wedding planner's desktop app. His task list begins with "decode each requested click or keystroke" and "format each reply correctly," both to be written by hand.

Those two items are what the SDK's computer toolset class covers. Computer use lets Claude operate a desktop through screenshots, mouse and keyboard, and in Python and TypeScript the place to start is this class, which parses each action Claude requests and builds its result.

The class is in beta, although the computer toolset itself (`computer_toolset_20260801`) is generally available with no beta header. Computer use remains client-side, so he still provides the sandboxed desktop, such as a dedicated virtual machine or container with minimal privileges, where his application executes the actions.